**`ask_with_zoom_tool_manual`: no built-in iteration limit**

`ask_with_zoom_tool_manual` is the hand-written Python tool loop in the Claude Cookbook's zoom tool notebook. It asks Claude a question about one or more images with a crop-and-magnify tool available. In the common path it is equivalent to the notebook's version built on the SDK's `tool_runner`, with two deliberate differences. The runner version stops at 20 iterations and allows 5 pause-turn re-entries (resumptions of a paused turn). The manual function has neither bound and runs until the model stops, so production use calls for a cap of your own.

```python
while True:
    response = client.messages.create(
        model=model, max_tokens=8192, tools=[ZOOM_TOOL], messages=messages
    )
```